Picture an inventory lookup tool, written in Java, whose database query throws. If the exception escapes the function, Claude receives a tool result flagged `is_error: true`, with no currently supported step in between where your code could intercept it. If the function catches the exception and returns its own text, such as "Inventory lookup is unavailable," Claude reads that text. Automatic conversion of thrown exceptions is the default behavior of the tool runner (beta) in the Java SDK for the Claude API, the helper that runs the tool-use loop.